**Month-end close question. Can the QuickBooks plugin for Claude actually handle transaction cleanup and reconciliation, or is it only for looking things up?**

It goes beyond lookups. The Claude marketplace listing for the Intuit QuickBooks plugin says it can categorize transactions, match transactions, and reconcile accounts in QuickBooks Online. Categorizing means assigning a transaction to the right category in the books, matching pairs a transaction with its corresponding record, and reconciling checks that an account's records agree. These three tasks are among the bookkeeping functions the listing names for the plugin, alongside reports and invoicing.